After a university lab wrapped up two research projects, its administrator, Tomasz, archived their Claude workspaces. A week later his script counted the workspaces on the lab's telemetry destination and got the same number as before. He suspected that the archiving had failed.

The count is expected. Tomasz's script calls the Claude API's List Telemetry Destination Workspaces endpoint, `GET /v1/organizations/telemetry_destinations/{destination_id}/workspaces`, and the list it returns includes archived workspaces. A workspace showing up there says that it is on the destination's workspace list. It doesn't show that the workspace is still active.

The endpoint's query parameters are `limit` and `page`, which control paging only. To report active workspaces alone, Tomasz compares each entry's `workspace_id` with his own record of the two archived workspaces and subtracts those from the total.